**When Claude Code makes several attempts at an API call, which attempt's client request ID ends up on the trace span?**

The final one. In Claude Code's optional OpenTelemetry distributed tracing, the `llm_request` trace span has the `client_request_id` value of the final attempt. The exception is a request that was cancelled, where you shouldn't count on that.

`client_request_id` is the client-generated UUID sent as the `x-client-request-id` request header, and it also appears on `api_request` and `api_error` events for first-party API connections. When you match a span to those events, match it to the last attempt. On events, the ID is absent for third-party provider backends, some background requests, and retries through the non-streaming fallback.